**A turn got cut short by a safety check, and right afterward a batch of tool results showed up flagged as errors. I never answered those calls. Who did?**

The server wrote them. In Claude Managed Agents (beta) with async tools, a `session.error` event that ends the turn because of a safety check by Anthropic isn't handled like most stops, which leave scripts open. The server ends the thread's scripts and closes their calls.

Closing a call means writing a result with `is_error` set to `true`: `user.custom_tool_result` for a custom tool, `agent.mcp_tool_result` for an MCP tool, or `agent.tool_result` for a built-in tool. Answering a closed call has no effect on it. In a self-hosted sandbox, a worker can still run a call that the server closed.